**Glossary: five terms used when a customer leaves Enterprise Frontier Safeguards**

These entries cover the objects a platform on Claude Platform handles when it stops serving a customer under Enterprise Frontier Safeguards (EFS).

**Eligibility mark.** A setting on the customer's user profile, shown in the Claude Console as **EFS eligible**. It comes off in one of two ways: the platform removes it and keeps the profile, or deletes the profile, which takes the mark along. Either route also requires moving the customer's traffic off EFS. The mark stays when the customer will be served with zero data retention (ZDR).

**Workspace without EFS.** The usual destination for rerouted requests, which continue to carry the customer's user profile ID. Its own storage, retention and Anthropic Human Review settings govern those requests. A customer's own bucket or key is not used there.

**Workspace for ZDR traffic.** The destination for a customer going from EFS to ZDR, unless the rules for stopping ZDR apply. A single mark serves both programs, so this customer's mark is left alone.

**Linked workspace.** A workspace linked to the customer's user profile. A customer-held bucket and any key remain attached to it after the traffic has been rerouted. Archiving the workspace detaches the bucket, and archiving can't be undone.

**`programs.efs`.** The user profile field a platform reads to confirm that EFS ended after the mark was removed. C# and Go spell it `Programs.Efs`. It usually becomes empty within seconds, which appears as `null`, or as `None` in Python and Rust, `nil` in Ruby and `Optional.empty()` in Java.